`quickEntryFileSharingEnabled` is a boolean managed-configuration key for Claude Desktop on third-party (3P) deployments, available since version 3.6556.1. It lets macOS users attach, in Quick Entry, the file that is open in another app's window. With the key off, the feature never asks for Accessibility access, and the off setting holds even where that permission was already granted. Another app's window that a user mentions with @ in a chat then comes without its file. The key does not govern Claude's other uses of the Accessibility permission, or files that users attach themselves.